**`disable-model-invocation: true` (Claude Code skills)**

`disable-model-invocation: true` is a frontmatter line in a Claude Code skill's `SKILL.md` that prevents Claude from starting the skill on its own. It is meant for workflows with side effects, such as cutting a release. The skill below, saved as `.claude/skills/release/SKILL.md`, runs only when the user types `/release`:

```markdown
---
name: release
description: Cut a new release. Bumps the version, writes the changelog entry, tags it and pushes the tag so CI can publish.
disable-model-invocation: true
---
1. Make sure you're on main with a clean tree. If not, stop and ask.
2. Run `pnpm changeset version` and commit the result.
3. Summarize the PRs merged since the last tag into CHANGELOG.md, one line each, user-facing changes only.
4. Tag `v<new version>` and push the tag. CI publishes from there, never publish from your machine.
```